The practice profile is the configuration file of the Product Counsel Plugin in Anthropic's claude-for-legal repository. It survives plugin updates and is stored here:

```
~/.claude/plugins/config/claude-for-legal/product-legal/CLAUDE.md
```

The profile is not static and improves with use. When an output relied on a default that should be tuned, the plugin's skills say so. The user can then re-run setup, edit the file directly, or tell a skill to record a new position.